A manually configured tunnel has its token in place, yet no traffic arrives from Anthropic for the private Model Context Protocol (MCP) servers behind it. One thing to check is whether a certificate authority (CA) was registered in the Claude Console and a server certificate signed by it was supplied. Had the stack used programmatic access, it would have generated and registered the certificate by itself. Either way, Anthropic connects to an MCP tunnel on Claude Platform (research preview) only once a CA certificate is registered.